Protocol version `2026-07-28` is what an MCP server has to support, along with the MCP Tasks extension, before a Claude Managed Agents session can have it run calls past the usual MCP tool time limit. On the Managed Agents side (beta, header `managed-agents-2026-04-01`), async tools are the prerequisite. With these conditions met, the choice rests with the MCP server: it picks the calls that it runs as MCP Tasks.